**Q: Our team uses Claude in the browser, Claude Code and Microsoft 365. Do we need to learn different model-switching behavior for each?**

One set of behavior covers all three. Automatic model switching, in which a request flagged by a safety classifier is re-run on another Sonnet model, works the same way for Claude Sonnet 5.6 and Sonnet 5.5 in each of these products:

- Claude on the web
- Claude Mobile
- Claude Desktop
- Claude Cowork
- Claude Code
- Claude Design
- Claude for Microsoft 365
- Claude Tag
- Claude Science

The exception is the Claude API, where model switching works differently. There it isn't active by default, and API customers have to opt into fallbacks and configure them.